`file_path` and `memory_type` are two fields that a Claude Code `InstructionsLoaded` hook receives on top of the common input fields. `file_path` is the absolute path of the instruction file that was loaded. `memory_type` gives that file's scope, which is `"User"`, `"Project"`, `"Local"`, or `"Managed"`.

```json
{
  "session_id": "abc123",
  "transcript_path": "/Users/.../.claude/projects/.../transcript.jsonl",
  "cwd": "/Users/my-project",
  "hook_event_name": "InstructionsLoaded",
  "file_path": "/Users/my-project/CLAUDE.md",
  "memory_type": "Project",
  "load_reason": "session_start"
}
```